**Aborting byte-silent streams in Claude Code, provider by provider**

Amazon Bedrock users who want Claude Code to monitor `vnd.amazon.eventstream` responses for wire-level silence have to ask for it by setting `CLAUDE_ENABLE_BYTE_WATCHDOG_BEDROCK=1`. Gateway connections, a custom `ANTHROPIC_BASE_URL` among them, are monitored with no opt-in, as are Claude Platform on AWS and the direct Anthropic API. Microsoft Foundry and Google Cloud's Agent Platform fall outside this particular timer. The timer is the byte-level watchdog, which ends a streaming response once bytes, SSE keep-alive pings included, stop arriving.